Claude Models on Google Cloud (Anthropic managed) offered four models when Anthropic announced its general availability on October 22, 2026: Claude Fable 5.1, Opus 5.5, Sonnet 5.5, and Haiku 5.5. Anthropic also said that new models ship on the Anthropic managed offering as they launch, so the list of four describes the lineup on that date.